Compliance Access Keys differ in where they can delete projects in the new projects experience through the Claude Compliance API. The reach depends on where and when the key was created:

- **Created in claude.ai after June 2026:** only the organization the key was created in.
- **Created at admin.claude.com:** any organization under the parent organization.
- **Older keys that work across all organizations:** most of them, though not all, reach any organization under the parent organization.